A chemist turned patent agent at a paint company sees that the accused coating contains every ingredient in a patent claim plus two more. His question is whether the extras get the product out of trouble. According to the `/claim-chart` skill in Anthropic's claude-for-legal repository, the claim's transitional phrase affects whether additional unrecited elements defeat infringement. Unrecited elements are those present in the product that the claim doesn't mention, like the two extra ingredients.

The skill sorts the phrases into three types. "Comprising" is open. "Consisting of" is closed. "Consisting essentially of" is semi-open.

Claude handles the transitional phrase in Step 1 of the skill's patent workflow, when it parses the asserted independent claims. The parse is shown to the user for confirmation, so the agent can check it before any mapping begins.